Finding properties by where they are, who owns them or what risk profile they carry is one of the tasks advertised by a real estate plugin in the Claude marketplace. Pulling rent trends and occupancy metrics is another. Both capabilities are claimed in the claude.com listing for Yardi Matrix, which can be added to Claude from that page.